**Expanding one link in Claude's theory-of-change diagram**

Each arrow in the theory-of-change diagram that Claude draws in chat connects two steps of a program's causal chain and can be expanded. A user clicks the arrow or asks Claude to focus on that link. Claude then names the assumption underneath, the things that typically break it, and the early signal that would show whether it is holding. In a mentoring program, the link between contact hours and stronger school connection is one candidate for this closer look.